**Flat and namespaced structures for Claude Code commands**

The flat structure and the namespaced structure are the two ways of organizing slash command files described in the plugin-dev command-development skill. A flat structure keeps every file directly in `.claude/commands/` and is recommended for 5-15 commands with no clear categories:

```
.claude/commands/
├── build.md
├── test.md
├── deploy.md
├── review.md
└── docs.md
```

A namespaced structure sorts the files into subdirectories and suits 15+ commands with clear categories. The skill also notes that `.claude/commands/` is a legacy format, with `.claude/skills/<name>/SKILL.md` preferred for new skills.